**`CLAUDE_CODE_PLUGIN_GIT_TIMEOUT_MS` and npm plugin sources**

`CLAUDE_CODE_PLUGIN_GIT_TIMEOUT_MS` configures the git timeout of the Claude Code plugin marketplace. It was added in Claude Code 2.1.51, which also updated the default timeout from 30s to 120s. For plugins installed from npm sources, that release added support for custom npm registries and for pinning a specific version.